To receive option mockups as ASCII art and fenced code blocks when Claude asks a clarifying question, a TypeScript Claude Agent SDK app picks the Markdown preview format. The mockups arrive in the `preview` field of the options in an `AskUserQuestion` call, which the app's `canUseTool` callback reads from its input; the field can still be `undefined` on a given option. The setting that produces this content is `toolConfig.askUserQuestion.previewFormat` with the value `"markdown"`:

```typescript
toolConfig: { askUserQuestion: { previewFormat: "markdown" } }
```